**The `cost-optimize` caching configuration on tau2-bench retail**

The Claude API skill's `cost-optimize` command produced a prompt caching configuration for the public tau2-bench retail harness with two cache breakpoints, the markers for where a cached prefix ends: one on the system prompt and one on the latest message. As shipped, that harness sends the entire conversation uncached on every turn. With Claude Sonnet 5 at default effort, Anthropic measured $0.223 USD per task uncached and $0.062 USD cached, a saving of 72%.